"Only discuss our catalog" is the kind of line a developer might give Claude as a standing instruction. It helps, yet Anthropic does not treat such an instruction as sufficient. If nothing in the product constrains what end customers submit or what is shown to them, the required enforcement is missing. On Claude Platform, an offering needs product-enforced limits in addition to any system prompt before it counts as non-promptable.